A car wash chain lets Claude update prices in a desktop program, and the Python executor passes whatever position it receives straight to the mouse driver. The developer wants a gate that stops a click aimed off the screen.

With Claude's computer use tool the application runs every action itself, so it should confirm that each request is safe and valid before executing it. A bounds check is one example:

```python
display_width, display_height = 1024, 768


def validate_action(action_type, params):
    if action_type == "left_click" and "coordinate" in params:
        x, y = params["coordinate"]
        if not (0 <= x < display_width and 0 <= y < display_height):
            return False, "Coordinates out of bounds"
    return True, None
```

A `left_click` outside the 1024x768 area yields `False` and the reason, and anything else yields `True, None`. The upper comparisons are strict, so an `x` of 1024 is refused.